**How to change the check-in interval for a Claude Code `/goal`**

A subagent or background shell command can keep a `/goal` waiting for its evaluation. After 30 minutes of that by default, Claude Code issues a check-in: a list of the running tasks with a request that Claude read their output, let healthy ones continue, and fix or stop stuck ones. To adjust the timing, follow these steps.

1. **Confirm the version.** Check-ins exist from Claude Code v2.1.234. The schedule below holds for every check-in from v2.1.239. On earlier releases only idle check-ins, the ones that Claude Code starts by itself in an interactive session, grew further apart. One delivered at the end of a turn recurred at the first interval.

2. **Pick the first interval and set it in minutes.**

   ```bash
   export CLAUDE_CODE_GOAL_CHECKIN_MINUTES=10
   ```

3. **Work out the later waits.** Each wait is twice the one before it, with a ceiling of four times the first interval. Your value scales the whole sequence.

   | First interval | Second wait | Third and later waits |
   | :- | :- | :- |
   | 10 minutes | 20 minutes | 40 minutes |
   | 30 minutes (default) | 1 hour | 2 hours |
   | 60 minutes | 2 hours | 4 hours |

4. **Use `0` only if you want two features off.** Setting `CLAUDE_CODE_GOAL_CHECKIN_MINUTES` to `0` ends check-ins and also disables automatic retries, the attempts that Claude Code v2.1.269 or later makes in an interactive session after a failure such as an overloaded server or a dropped connection.